The Files API, Claude Platform's feature for uploading files and referring to them by ID, needs no beta header when it is used from the Anthropic Rust SDK. All of its operations hang off `client.files()`: `upload`, `download`, `list`, `retrieve_metadata` and `delete`. An upload, for example, is made directly on the client with no header setup beforehand:

```rust
use anthropic::Upload;

let upload = Upload::from_path("report.pdf").await?.content_type("application/pdf");
let file = client.files().upload(upload).await?;
```